**I was going to give Inference hooks three routes on my server, one each for prompts, tool calls and files. Is that the expected layout?**

No. With Inference hooks (Claude Enterprise organizations only), Anthropic posts to the single URL that your administrator configures, and your AI security server, the HTTPS service that returns allow or deny verdicts, sorts events by reading the top-level `type` field in the JSON body:

- `"prompt"`: a governed inference request.
- `"tool_call"`: a model response that contains tool calls.
- `"file"`: a file that a file check covers.

Branch on that value inside one handler. Include a fallback branch as well, because a `type` you don't recognize has to be handled gracefully for forward compatibility.